**Basic CRUD for user profiles in the Anthropic Python SDK: which methods, verbs and return types?**

All five are on the beta resource `client.beta.user_profiles`.

- `create(**params)` sends POST /v1/user_profiles and returns a `BetaUserProfile`.
- `retrieve(user_profile_id)` sends GET /v1/user_profiles/{user_profile_id} and returns a `BetaUserProfile`.
- `update(user_profile_id, **params)` sends POST /v1/user_profiles/{user_profile_id} and also returns a `BetaUserProfile`.
- `list(**params)` sends GET /v1/user_profiles and returns a `SyncPageCursor[BetaUserProfile]`.
- `delete(user_profile_id)` sends DELETE /v1/user_profiles/{user_profile_id} and returns a `BetaDeletedUserProfile`.

If you are matching these calls against HTTP logs, keep in mind that the update goes out as a POST to the profile's own path, the same path that retrieve and delete use.